**Questions and answers: tasks, runs, and the Claude Compliance API**

These answers apply to Claude Enterprise organizations, the only ones with access to the Compliance API's session endpoints. Coverage of some products is in beta. A session is a single conversation with Claude, and the remote session list is the listing of sessions that run in the cloud in Anthropic-managed environments, along with certain other sessions.

*Can I ask the API for every scheduled task in my organization?*
No. The Compliance API has no endpoint for listing scheduled tasks, none for retrieving one, and none for deleting one. It exposes runs rather than the tasks behind them.

*Which runs are exposed?*
Cloud runs of Cowork scheduled tasks come back in the remote session list, and that includes tasks users set up in the unified Claude experience. Most runs of Claude Code cloud scheduled tasks are absent from the list.

*Will the Activity Feed tell me when someone changes a task?*
It will not. Creating, editing, and deleting a scheduled task are all user actions that the Compliance API's Activity Feed leaves unrecorded.

*What happens to past runs once a user deletes the task?*
The sessions those runs started are deleted along with it, and the Compliance API offers no way to get them back.

*Does the feed at least show that those sessions were removed?*
No entry is written for them either, so both the task's deletion and the resulting session deletions are missing from the Activity Feed.

*Which credential reads the runs that are available?*
Use a Compliance Access Key with the `read:compliance_user_data` scope. An Admin API key (`sk-ant-admin01-...`) receives 403 Forbidden from the session endpoints.